**Skipping a redraw when a Claude Code mod has nothing to show**

Sometimes a mod's `ui.render` hook fires for a part of the Claude Code interface while the mod has nothing to add yet. A mod that appends a tool-call count to the spinner is in that position when its `calls` counter is still zero, and the spinner should keep its normal look. An early check in the JavaScript hook handles this by handing the untouched event to `next`, so that Claude Code's own drawing stays:

```javascript
if (calls === 0) return next(e)
```